**Someone added my plugin from the directory on claude.ai. Do they have to install it again in Claude Code?**

They don't need a second install. A person who installs your plugin from Anthropic's directory on claude.ai has it on their account, and Claude Code loads it from there through account sync. Anthropic's directory is the catalog that people browse on claude.ai and in Cowork to add plugins and connectors.

In Claude Code the plugin loads as `<name>@synced`. A plugin called `deploy-helper` therefore shows up as `deploy-helper@synced`, whereas the same plugin installed from your own marketplace would carry that marketplace's name, as in `deploy-helper@your-marketplace`.